**Q: Our HTTP client instrumentation already adds trace headers to outgoing calls. Do I need to disable OpenTelemetry in the Anthropic SDK completely so it stops adding its own?**

You don't. Turn off just propagation, which is the SDK's sending of trace context and baggage headers (such as `traceparent`) with each request. In the Python SDK:

```python
from anthropic import Anthropic

client = Anthropic(open_telemetry={"propagation": False})
```

The client stops sending those headers but continues to emit spans. Propagation is on by default, and the environment variable `ANTHROPIC_OPEN_TELEMETRY_PROPAGATION=false` also switches it off. Every Anthropic SDK except C# has the option. Note that passing `open_telemetry` in code overrides all `ANTHROPIC_OPEN_TELEMETRY*` environment variables, so nested keys you omit fall back to their defaults.